**Pointing Claude Desktop at per-user configuration**

When settings differ from user to user, an organization can host an HTTPS endpoint that answers each caller with a JSON overlay of configuration values. Whatever that overlay sets takes priority over the local settings, and those values turn read-only in the app. Claude Desktop learns the address of this endpoint, called a bootstrap server, from a string placed in an MDM profile or the local configuration file. That string is `bootstrapUrl`, supported from Claude Desktop 1.10628.0.